**Standing work in Claude Tag**

Standing work is the term that covers scheduled Claude Tag work, such as a daily recap that @Claude posts in a Slack channel every weekday morning. Scheduling it is not a permanent commitment. You can list your scheduled work later to see what has been set up, and you can cancel it, for example when a morning rollup is no longer wanted.